A platform administrator, Kwame, connects his company's AI assistant to two vendor servers. The assistant learns promptly when the first vendor adds an action, but it hears nothing from the second.

Under the Model Context Protocol (MCP), version 2026-07-28, the message announcing tool changes is `notifications/tools/list_changed`, and two conditions must both hold. On the client side, the MCP client connected to that server must have requested `"toolsListChanged": true` in the `notifications` filter of its `subscriptions/listen` request, because the message goes only to clients that asked. On the server side, the MCP server must have declared `"listChanged": true` in its tools capability, because the message is available only from such servers.

Kwame checks both for the silent vendor. If the server never declared `"listChanged": true`, subscribing will not help, and the assistant has to call `tools/list` periodically to stay current.